An investor relations associate at a fund receives a due diligence questionnaire that repeats many questions his colleagues answered, and had signed off, last quarter. He wants help drafting, but he wants the draft built on that wording.

The AutoRFP.ai connector for Claude addresses this case. Its marketplace listing says users can draft with content their team has already written and approved. When someone is answering a security questionnaire, building a proposal section or replying to a due diligence questionnaire, Claude works from the team's reviewed answers, for what the listing calls an "accuracy-first response." For the associate, that means asking Claude to draft the reply with the connector added, so the starting material is what his team reviewed. An AutoRFP.ai account is required.